**Q: Our approval handler for Claude Managed Agents crashed and missed a confirmation. I expected the tool call to time out eventually, but the session just sits there and my new messages go nowhere. What's happening?**

There is no timeout to wait for. A tool call whose tool-use event has an `evaluated_permission` of `ask` is paused for confirmation, and it waits indefinitely until your client sends a `user.tool_confirmation` event for it.

The stalled messages most likely have the same cause: without async tools, a paused call blocks new messages. Send the missing `user.tool_confirmation` to release the pause. Going forward, have your runtime code answer each `ask` tool-use event at the moment it arrives on the Claude Managed Agents event stream.